A junior associate adapting her team's export workflow is tempted to skip the step that guards spreadsheet cells against hidden formulas, since the file is only going to coworkers. She wants to know whether the step can be dropped.

The entity-compliance skill in the corporate-legal plugin of Anthropic's claude-for-legal repository calls its formula injection defense "not optional". The defense prefixes cells holding text from a document, tool result or user paste with a single quote, so that the text is displayed and not executed.

The skill gives Claude its reason in one sentence: "A spreadsheet your user opens in Excel that triggers a macro or exfiltrates data via DDE is a supply-chain attack on your user." The person harmed is the one who opens the file, and the skill treats counterparty-sourced text in it as attacker-controlled, so the step stays in.